"Route final NDA through your standard approval process." is the default line Claude is told to add to an NDA triage when the team has set no closing instruction. A team that wants its own wording on every output, reproduced word for word, can configure something like this:

```
closing_action: "Submit to [CLM] using the standard NDA workflow.
Legal will confirm before routing for signature."
```

The nda-review skill in the commercial-legal plugin of Anthropic's claude-for-legal repository reads this `closing_action` value from `## NDA triage preferences` in `~/.claude/plugins/config/claude-for-legal/commercial-legal/CLAUDE.md`.